**Reporting a failed background job to Claude without a field conflict**

A slow job that was first answered as running may later crash, and the application then sends a second `tool_result` with `status: "failed"`. An SDK's error helper is a trap at that point if it fills in `is_error` on its own, because the Claude Messages API doesn't permit one block to hold `status` and `is_error` together. The fix for async tools code is to skip the helper and assemble the `tool_result` block directly.

```json
{"type": "tool_result", "tool_use_id": "...", "content": "api: RuntimeError: The test run was stopped.", "status": "failed"}
```